**How the Prior Authorization Review Skill Chooses a Letter Template**

The Prior Authorization Review skill is a Claude Code skill in the anthropics/healthcare repository, built for health insurance payer organizations. It processes prior authorization (PA) requests from healthcare providers and proposes decisions for a professional to review and sign off. A payer can shape the notification letters that the skill produces by supplying custom templates.

Template selection takes place during Subskill 2, which is named Decision & Notification. At that stage the skill automatically searches its notification letter templates folder for custom templates, and when it finds one that matches, it uses that file to generate the letter.

The match depends on keywords in the file name. A file whose name contains "approval" or "approve" serves as an approval letter template. One containing "denial" or "deny" is used for denial letters. The words "pend" or "pending" mark a template for pend letters, which list the documentation that is required and the date by which it must be submitted.

Custom templates are optional. If the search turns up no custom template, the skill falls back to generating the letter from the decision type and the available data.

For a payer that wants to see what an approval letter can look like, the skill provides a sample format in the file `Medicare_PA_Approval_Letter.pdf`, located in `prior-auth-review-skill/assets/`.